**Tokens got rarer after a change to the request**

An integration that had been resuming long turns now sees some responses stop with no token in `stop_details`. The `resumption-2026-10-08` header and `"resumption": {"type": "enabled"}` are still sent. One thing to check is what was added to the request. In the Resumable Messages beta on the Claude API, some requests pause at fewer points and can therefore end without a resumption token. Examples are requests that include an output format or a strict tool.